In a planned change of the agent identity key, self-hosted Claude Managed Agents servers should sign with the new key only once all receivers have it, and after a leak all receivers need the new set right away. MCP servers and gateways may not be the whole list. Authorization servers and the client registration behind each `client_id` setting also belong on it, and each authorization server's administrator should be sent every published key set. This applies to deployments using workload authorization grants.